Slack is the chat surface that one @Claude configuration guide is currently written for, and `Read` is the only entry in that guide's `allowed-tools` frontmatter field, which appears as `allowed-tools: Read`. The guide in question is the `config-guide` skill, part of the claude-tag-troubleshoot plugin in the GitHub repository anthropics/claude-tag-plugins.